**Is Claude Pro month-to-month only, or can I pay for a year?**

Both options exist. Claude Pro, the paid plan for individual consumers, lets you choose between a monthly and an annual billing period. You make the choice during sign-up: after you click "Get Pro plan" on the upgrade page at claude.ai/upgrade, you select the billing period, then enter your payment information and click "Subscribe". The choice is offered to new users and to existing free users alike.

The period you pick also determines when the subscription renews, since by default Pro renews automatically at the end of each billing period, whether that period is monthly or annual.